**Q: I typed everything into the Claude LTI key form in Canvas and hit Save. Am I done with the key, and where does the Client ID everyone mentions come from?**

One more action remains. Clicking "Save" on the Claude LTI Developer Key in Canvas LMS generates a Client ID for that key, and after saving you still need to toggle the key's state to **On**. Only then is the developer key stage complete. Keep the Client ID handy: you enter it when installing the Claude LTI as an app in Canvas with the "By Client ID" configuration type, and again when enabling the Canvas connector in Claude for Education organization settings.